The Android Lifecycle Workflow page in the Zoom plugin for Claude ties the rendering of remote users to events from the session. Its fifth operational step for a Zoom Video SDK app is "Render remote users when events indicate media state changes." That step follows the one that starts the local camera and microphone. The page is in the plugin's Video SDK skill, under the partner-built folder of Anthropic's knowledge-work-plugins repository on GitHub.